You have no confirmation pending, yet the session on your self-hosted sandbox is still `idle` with stop reason `requires_action`, and the agent's custom tool call has not returned. In the Claude Managed Agents beta, the remaining explanation for that call is that neither a worker nor a client serves the custom tool. Resolving it means having a worker or a client serve that tool so the call has something to answer it.